An engineer at a small video-sharing startup is told to catch violent uploads. He finds the content policy enforcement cookbook in Anthropic's claude-cookbooks repository and wonders whether to build on it.

The cookbook's own README advises against that. It calls the pattern "the wrong tool for standard single-category detection like CSAM or violence," CSAM meaning child sexual abuse material, and says dedicated classifiers are the right choice for that work.

The pattern was built for a different job. A compiler has Claude turn policy clauses into rules over a schema of fields, an extractor has Claude read each submission into typed fields, and a rule engine in plain Python produces the verdict. That design fits a policy an organization writes itself and changes often. For detecting violence as one standard category, the engineer should use a dedicated classifier.